**A colleague says every Microsoft Foundry customer automatically gets ZDR for Claude. Is that right?**

Your colleague is overstating it. Legacy zero data retention (Legacy ZDR) does exist on Claude in Microsoft Foundry, but it isn't automatic. It is available to eligible customers, it has to be requested, and the request is subject to Anthropic's approval.

Legacy ZDR means that Anthropic does not store customer prompts or responses at rest after the API response is returned, except where needed to comply with law or combat misuse. Anthropic is the data processor for Claude in Microsoft Foundry. Until you have qualified as eligible, made the request and received Anthropic's approval, don't treat your Foundry usage as covered by Legacy ZDR.